**Q: So Amira chose Claude purely on benchmark scores, right?**

A: Not purely. Anthropic's case study says safety was equally important in Amira Learning's selection process for its AI reading tutor. Ran Liu, Amira's Chief AI Scientist, said, "We know Anthropic prioritizes safety and accuracy in their models." Language ability was a further factor. In Liu's words, "Claude has consistently performed well with language tasks, making it well-suited for the dialogues that power comprehension tutoring in Amira." The case study does not name the Claude model version behind that assessment.